A community theater manager collects audition sign-ups through online forms and already does most of her planning in Claude. She wants to stop switching to a separate website every time she needs to make a form or see who has responded.

Cognito Forms is listed as a plugin in the Claude marketplace, at claude.com/marketplace/plugins/cognito-forms. Its tagline reads "Create forms, analyze submissions, and download files". The listing says the plugin lets users create forms and manage their form data without leaving Claude, which is the switch she wants to avoid.

To get it, she opens the listing page and uses the "Add to Claude" link, which opens in a new tab. The listing says it is available on Pro, Team, and Enterprise plans, and setup requires Administrator access in her Cognito Forms organization.